Players of a tabletop-style adventure game can pick their narrator's model from a menu at any point in a campaign. The developer wonders what happens to the reasoning that Claude Sonnet 5.6 produced when a player picks another model, and considers deleting it from the saved campaign.

That reasoning lives in thinking blocks, and their reach is narrow. Blocks from Claude Sonnet 5.6 carry over to exactly one other model, Claude Opus 5.6. In a request to any other model, the API drops them. Claude Sonnet 5.5 differs here: its blocks carry over to several other models.

Since the API does the dropping, the game has no need to delete anything. It should keep sending the full history, blocks included. If the player later returns to Claude Sonnet 5.6, the model can then read its own earlier blocks again.